After you dismiss a flagged session on a self-hosted Claude Managed Agents server, expect no risk detection email about it unless a later review flags it once more. A stricter rule covers sessions found before email was configured. Risk detection never sends email about a session that a daily check found while the server had no `mail` settings.